**Inputs to an Agent Skills eval run**

An eval run, one execution of a test case for an Agent Skill, is given four things: the skill path, the test prompt, any input files and the output directory. Instructions for a with-skill run look like this:

```
Execute this task:
- Skill path: /path/to/csv-analyzer
- Task: I have a CSV of monthly sales data in data/sales_2025.csv.
  Can you find the top 3 months by revenue and make a bar chart?
- Input files: evals/files/sales_2025.csv
- Save outputs to: csv-analyzer-workspace/iteration-1/eval-top-months-chart/with_skill/outputs/
```

The baseline run, used for comparison, keeps the same prompt, omits the skill path and saves to `without_skill/outputs/`.